A member's per-user spend limit can rise by a fixed amount for the remainder of the request's period with no approve call or admin action on that request. This occurs when the organization's auto-approval setting approves the member's spend limit increase request automatically, and the raise applies to the limit for the request's `period`. To find out when the temporary raise ends, read the limit's `auto_raise` field in the Claude API (beta) while the raise is active. The request's `resolution` is then the `BetaSpendLimitIncreaseRequestAutoApprovalResolution` variant.